**Tunnel endpoints that can change with no deprecation period**

Code that fetches MCP tunnels from the Claude API, for example by calling `GET /v1/tunnels/{tunnel_id}` with the header `anthropic-beta: mcp-tunnels-2026-06-22`, cannot count on a deprecation period ahead of changes. The reason is the status of the API being called: these endpoints are part of the Tunnels API, and the Tunnels API is a research preview.